"Safety at every layer" is how Anthropic describes pairing its own models with the protections of a cloud platform. At the model level are Anthropic's safety-focused Claude models. Around them sit the infrastructure, the unified governance, and the security controls that Google Cloud provides. The phrase appears on Anthropic's page for Claude on Google Cloud, the offering that joins these parts.